**What ends a pause, and what gets sent**

Before a regatta, a sailing club's assistant runs a slow wind simulation. Claude asks to pause until it is done, and the developer isn't sure when to reply, or whether the forecast needs its own message.

This is a held `wait` call, part of async tools on the Claude Messages API: the response called only the `wait` tool while a background call was running, so the loop leaves that call unanswered. The hold ends when a running call finishes or when the time limit passes. The loop then answers the wait call and puts any late results (final results of calls that earlier got a running result) in the same message. Anthropic's Python example does it this way:

```python
late_results = take_finished(limit)  # returns on the first finish or at the limit
# first_results receives the answer to the wait call
add_results([*first_results, *late_results])
```

`add_results` writes both into one `user` message.